# Skills and progressive disclosure in Claude

Anthropic's guide "Skills explained: How Skills compares to prompts, Projects, MCP, and subagents," dated March 5, 2026, covers Claude apps and the Claude Platform. It takes each agentic building block in turn, says when to use which, and shows how to combine them, whether the work happens in Claude Code, through the API or on Claude.ai. Skills are the first block it treats.

A Skill is a folder. Inside it are instructions, scripts and resources, which Claude discovers and loads dynamically when they bear on the task at hand. The guide likens Skills to specialized training manuals that give Claude expertise in a particular domain, and its range of examples runs from working with Excel spreadsheets to following an organization's brand guidelines.

Claude does not load a whole Skill at the outset. On meeting a task, it scans the available Skills for relevant matches, and the contents arrive in stages under a scheme called progressive disclosure. Metadata comes first, at ~100 tokens, and carries just enough information for Claude to know when the Skill is relevant. The full instructions, at <5k tokens, load when they are needed. Bundled files or scripts come last and load only as required.

The guide illustrates the idea with a brand guidelines Skill. A company puts its color palette, typography rules and layout specifications into the Skill. According to Anthropic, when Claude then creates a presentation or a document, it applies those standards automatically, and nobody has to explain them each time.